**`bill_to: "self"` for an unlinked customer**

`bill_to: "self"` puts the cost of a request on your own organization. In Linked billing, part of Claude Platform OAuth (beta), it lets you continue serving a customer after their connection is unlinked, with you paying for those requests. The unlink leaves the customer's user profile in place: nothing is deleted, and the Claude Console displays the profile as **Unlinked**.